# What leaves your machine during a Claude Code session

In ordinary use of Claude Code, the material sent to the API is limited to the parts of your files that the current task requires. The files themselves are read locally, where the tool runs, with no whole-repository upload or index. An entire conversation, along with whatever code appears in it, reaches Anthropic in two cases that you trigger yourself. One is agreeing to share a session transcript after a survey. The other is sending a report with the `/feedback` command.